A startup's chief technology officer is deciding where to spend next year's limited security effort. He asks which kinds of companies are likely to hold up best as attackers gain speed from AI.

Anthropic offered a forecast in its May 27, 2026 article "Zero Trust for AI agents." It predicts that the organizations best positioned for the shift will have two traits. Their fundamentals will be strong enough that AI-assisted scanning finds fewer bugs in the first place. Their agent deployments will also be "architected for breach from day one," which matches the Zero Trust principle of assuming that breach has already occurred. This is Anthropic's expectation about the future and not a measured result. For the CTO, it points to two areas: the basic security quality of his systems and the initial design of his agent deployments.